"Why is our overhead nowhere near 4,500 tokens?" asks a new hire at an auction house, where Claude fills in lot details in a desktop cataloging program. She compared the agent's numbers with a figure a colleague quoted and suspects broken logging.

The logging may be fine, because the agent declares `computer_20250124`, an earlier version of the computer use tool. The figure of about 4,500 input tokens belongs to `computer_toolset_20260801` with its default members. The earlier versions, `computer_20251124` and `computer_20250124`, have their own numbers. They add 466–499 tokens to the system prompt, and each tool definition takes about 735 input tokens, as measured with `computer_20250124`.

Those earlier figures do not apply to `computer_toolset_20260801`. She should check which version string a request declares and then use the matching set of numbers.